**Failing a CI job when an MCP server is too slow or error-prone**

A CI job can rely on an exit code alone to reject a server that misses its targets under load. The MCP Inspector exits `10` when a limit is broken. Too many failures is caught by `--load-max-error-rate`, a fraction from `0` to `1` (`load_error_rate_exceeded`). Slow responses are caught by `--load-max-p50`, `--load-max-p95` and `--load-max-p99`, in milliseconds (`load_p50_exceeded`, `load_p95_exceeded`, `load_p99_exceeded`). Too few successful calls per second, the `okThroughput` figure, is caught by `--load-min-throughput` (`load_throughput_below`). Limits of 1% failures and a 250 ms p99 look like this:

```bash
mcp-inspector --cli <server> --method tools/call --tool-name search \
  --tool-arg query=mcp --load --load-requests 1000 \
  --load-max-error-rate 0.01 --load-max-p99 250
```